Pushed authorization requests (RFC 9126) are optional in signing in with Claude, a Beta Service built on two OpenID standards. The sign-in flow and the ID token follow OpenID Connect Core 1.0, while the discovery document follows OpenID Connect Discovery 1.0. Two exceptions are known. ID tokens are signed with ES256 by default, whereas OpenID Connect's default is RS256. An app also can't require the person to complete a new sign-in.